Omar reports weekly on the memory history of a sales-forecasting agent, and he wants a column that marks the entries someone has blanked out. His workaround is a spreadsheet where colleagues are supposed to log each one by hand, and they often forget.

The Claude API's memory stores (beta) already carry this information. Each entry in a memory's history is a `BetaManagedAgentsMemoryVersion` object, and its `redacted_at` field is the one to check to find out whether the version was redacted. In the example response of the Redact a Memory Version endpoint it holds a timestamp:

```json
"redacted_at": "2019-12-27T18:11:19.117Z"
```

Watching for a failed request would not work as a test, because retrieving a redacted version succeeds, with `content`, `path`, `content_size_bytes` and `content_sha256` set to `null`. Omar fills his column from `redacted_at`.